# Worked example: limiting a Claude Tag allow rule to documentation pages

A team has a Bundle Domain, a network rule of a Claude Tag Bundle, that allows requests to `example.com` on port 443. They want it to cover only `GET`, `HEAD` and `OPTIONS` requests for `/docs` and the paths under it. They use the Claude API's beta Update Bundle Domain endpoint.

The `methods` field takes any of `"GET"`, `"HEAD"`, `"POST"`, `"PUT"`, `"PATCH"`, `"DELETE"`, and `"OPTIONS"`. Null would cover them all, `POST` and `DELETE` included, so the team sends three names. For paths, `path_patterns` takes RE2 regular expressions, with null meaning every path. Because a pattern can match anywhere in the path, they anchor theirs with `^`.

```bash
curl https://api.anthropic.com/v1/organizations/claude_tag/bundles/$BUNDLE_ID/domains/$DOMAIN_ID \
    -H 'Content-Type: application/json' \
    -H 'anthropic-version: 2026-10-21' \
    -H 'anthropic-beta: experimental-claude-tag-2026-10-21' \
    -H "Authorization: Bearer $ANTHROPIC_API_KEY" \
    -d '{"match": {"methods": ["GET", "HEAD", "OPTIONS"], "path_patterns": ["^/docs(/|$)"]}}'
```

Hosts and ports are omitted, so they do not change. A body of `{"match": {"hosts": ["example.com", "*.example.com"]}}` with the same headers would edit the hosts instead.

The 200 response is a `BetaClaudeTagBundleDomain` object shaped like this:

```json
{
  "id": "apr_01SvpyRQK3nN6eH9uhRA7n1q",
  "action": { "type": "allow" },
  "bundle_id": "capp_011CZkZjLP1cWxj5EtMmdgbq",
  "created_at": "2026-12-01T17:00:00Z",
  "match": {
    "condition": null,
    "hosts": ["example.com"],
    "methods": ["GET", "HEAD", "OPTIONS"],
    "path_patterns": ["^/docs(/|$)"],
    "ports": [443]
  },
  "read_only": false,
  "type": "bundle_domain",
  "updated_at": "2026-12-01T17:00:00Z"
}
```